You are unsure whether an earlier request attached a Claude Tag Bundle (a named set of access for Claude) to a Slack channel, and you send the request once more. If the Bundle is already attached there, the beta Claude Tag API, available to Claude Enterprise organizations only, responds with the attachment made before: the existing Bundle target. The same goes for attaching again to a workspace.